What to build, how to grade it and how many iterations to allow are the three things a developer can specify when giving a Claude Managed Agents session (beta) a goal. The task, such as "Build a DCF model for Costco in .xlsx", goes in `description`. The grading criteria go in `rubric`, which cannot be left out. The iteration limit goes in `max_iterations`; omitting it means 3, and no more than 20 is allowed. All three belong to the `user.define_outcome` event.